Anthropic's article "Building AI agents for startups", published November 3, 2025, offers advice on where a young company should begin with AI agents, meaning systems that manage business processes on their own with human-in-the-loop oversight. Its suggestion is to start in areas that meet two conditions: people already oversee the work, and imperfect automation won't create major problems. In those areas, agents can cut workloads right away while humans check what they produce.